Two known-good identities help isolate why Zoom Phone endpoints reject a token that works elsewhere. Repeat the test once with an admin known to be licensed and once with a user known to be licensed. "Forum-Derived Top Questions (Phone)", a reference in the partner-built Zoom plugin for Claude, recommends this re-test for the error "Zoom Phone Has Not Been Enabled", which carries code `2013` or `2031`.